**Q: Honestly, half my week as an MCP maintainer goes to scheduling calls, fixing calendar entries and pinging people on Discord. Is any of that going to be automated?**

It is on the list. The Infrastructure Working Group of the Model Context Protocol (MCP) project has two initial deliverables aimed at that work. The first is to automate meeting setup, calendars, agendas, and notifications. The second is to add Discord notifications and MCP bridge support for important events.

These are active work items, with tasks, owners, dates, and progress to be tracked on a shared GitHub Project board. The group handles the tooling side only: setting moderation policy or communications policy is outside its scope.